**Verifying `TRIAGE_REPORT.md`**

`TRIAGE_REPORT.md` is the report produced by the Sentry triage quickstart in `anthropics/claude-quickstarts`, and the setup checklist gives five checks for it. Searches are constrained to the selected organization and project. Top issues are ranked by users affected. The status of Seer, used for root-cause analysis when available, is explicit. Each top issue carries either the **Seer RCA** or the **Model hypothesis** label. Lastly, no issue state, code or pull request was changed.